# How to set up the Common Room plugin in Claude Cowork

The Common Room plugin is a partner-built plugin kept in the `partner-built/common-room` folder of the anthropics/knowledge-work-plugins repository on GitHub. It links Claude to Common Room's MCP server, the connection through which Claude reaches Common Room data, and adds ten skills and two commands for sales work such as account research, call prep and weekly briefings. Getting it running involves three steps, one of which can be skipped.

**Step 1: Check the Common Room connection.** Open your Cowork settings and confirm that the Common Room MCP server (`mcp.commonroom.io/mcp`) is both connected and authenticated. This server is the primary data source for everything the plugin does.

**Step 2 (optional): Add a calendar.** A calendar MCP server lets the plugin look up your meetings automatically for call prep and for weekly briefings. If you leave it out, the `call-prep` and `weekly-prep-brief` skills ask you to supply the meeting details instead.

**Step 3: Install the plugin.** After installation, every skill and command can be used right away. Skills load when you describe a task in conversation, for example "Prep me for my call with [company]", while commands such as `/weekly-brief [date range]` are invoked explicitly.

**Going further.** To customize the plugin, read its `CONNECTORS.md` file. That document covers two topics: the details of the calendar connector from step 2, and an explanation of how tool references work.